**Six codes for a failed web search in the Claude Messages API**

Error handling for the web search tool in the Claude Messages API has six codes to cover: `query_too_long`, `request_too_large`, `too_many_requests`, `max_uses_exceeded`, `unavailable` and `invalid_tool_input`. A code arrives inside the response's `web_search_tool_result` block, where an error object takes the place of the array of search results in `content`:

```json
{"type": "web_search_tool_result_error", "error_code": "query_too_long"}
```

The field to read is `error_code`, and the object that holds it has the type `web_search_tool_result_error`.